A lab-automation agent starts slow simulations and gets the numbers several turns later. Its conversation history also carries Claude's thinking blocks, and the developer fears that a placeholder answer followed by a delayed one will count as tampering with that history.

The features involved on the Claude API are async tools, where a slow call is answered right away with `status: "running"`, and preserved thinking, which applies a prefix check to the conversation. Ordinary async traffic is safe: running results and late results both pass the prefix check. The agent can send the placeholder and then the simulation output from its manual loop, which async tools require.

Certain edits can fail the check, for example editing a result that comes before a response with a thinking block. The outcome of a failure depends on the model, so handling written for one model shouldn't be assumed to suit another.